On a model older than Claude 4.5, the Claude API responds with a validation error if the sum of input tokens and `max_tokens` is larger than the context window. You may prefer what Claude 4.5 models and newer do, which is to accept the request and halt with `stop_reason: "model_context_window_exceeded"` only if generation fills the window. To get that handling on the earlier models, send the beta header `model-context-window-exceeded-2025-08-26`.